**Q: If the NCR has unknowns, root-cause-capa keeps them visible in the 8D instead of dropping them. Have I got that right?**

You have. The root-cause-capa skill in Claude for Manufacturing tells Claude to carry the open questions of a nonconformance report (NCR) forward and never close them by omission. It names three cases for the 8D, the corrective action report with sections D1 through D8:

- A scope with `qty_suspect_is_minimum` is printed as "at least N" in D2 and in the customer pack.
- An `escape_possible` NCR keeps its shipment check open in D3.
- A null `qty_found` stays null, along with its reason.

A suspect quantity recorded as a minimum therefore reaches the customer worded as a minimum.